The new release of the Claude Agent SDK for Python is on PyPI, yet Callum notices that the main branch still shows the old number. He opens an editor to bump the version files and write release notes himself.

Those edits already exist. The release workflow in `.github/workflows/publish.yml` creates a release branch with version updates and opens a pull request to main that contains:

- the updated version in `pyproject.toml`
- an updated `src/claude_agent_sdk/_version.py`
- an updated `src/claude_agent_sdk/_cli_version.py`, which records the bundled Claude Code CLI version
- an auto-generated `CHANGELOG.md` entry

Opening the pull request is where the automation hands over. The last step of a release is to review and merge that release PR, which updates main with the new version information. Callum closes his editor, reviews the PR and merges it.